# How to manage agents as code with `ant apply`

The `ant apply` command arrived in version 1.30.0 of the ant CLI (command-line interface), which Anthropic announced in its changelog on September 3, 2026. These steps follow the workflow that Anthropic described for it.

**1. Describe the resources in files.** Write the descriptions inside your repository. The command works with agents, environments, skills, memory stores, and deployments.

**2. Run the command.**

```
ant apply
```

**3. Approve the plan.** The command prints a plan. Read it, then give your approval.

**4. Commit the lockfile.** Running `ant apply` writes a lockfile named `claude-lock.json`. Add this file to the repository with a commit. Anthropic gives the reason directly: with the lockfile committed, later runs "update the same resources instead of creating new ones."

**5. Run it again when the files change.** A later run can happen on your own machine or in CI (continuous integration, the automated jobs that a team runs against its repository). The committed `claude-lock.json` serves both cases. Suppose you describe an agent and a memory store, run `ant apply` on your laptop, approve the plan, and commit the lockfile. When you edit the agent's file afterward and a CI job runs `ant apply`, that run updates the existing agent and does not create a second one.